**If Claude's tool search only turns up a need for one piece of the computer use toolset, does just that member tool get loaded?**

No, the whole set arrives. In the Claude API, `computer_toolset_20260801` (computer use) and `browser_toolset_20260801` (browser use) are each treated as one unit for deferral and expansion. Once a search discovers a deferred toolset, every enabled member tool of that toolset loads into Claude's context at the same moment.

The configuration rules reflect this. You set `defer_loading` on the member tools inside the entry's `configs` object, and it must resolve to the same value for each enabled member. Setting it on the toolset entry itself gets the request rejected.